**Q: I assume the HireOtto Marketing Skills plugin for Claude only works on reports that I export and paste in. Is that right?**

No. According to its listing in the Claude marketplace, HireOtto Marketing Skills works with live authorized data, which it reaches through MCP connectors that HireOtto hosts. Each connector links to one of HireOtto's servers, such as googleads.hireotto.com for Google Ads. With that live data, the plugin lets you review five areas: how campaigns are performing, how budgets are pacing, the health of an account, organic rankings, and conversion tracking.